**Conditions for picking up a saved session from Claude Desktop over SSH**

A user who wants to continue a saved session on an SSH host from inside Claude Desktop depends on how the device is set up. Requests have to go directly from the device to Amazon Bedrock, and the installed Claude Desktop has to be the version that the feature requires. Versions earlier than 18.19841.0 add a timing condition: the session is new and no message has been sent in it. These are the points to check when the slash menu doesn't offer `/resume`.